**Questions about waiting for a user's answer in MCP**

These answers concern Model Context Protocol (MCP) proposal SEP-2322, Multi Round-Trip Requests, created 2026-02-03. It reached Final status and is a historical record, so the current specification takes precedence.

*How long might a server wait on an elicitation?*
An elicitation asks for user input during a call, and the wait is unbounded: days, months, or forever. Both earlier workarounds, shared storage and stateful load balancing, kept a tool instance in memory on a particular server indefinitely. Both also relied on an SSE stream, a problem wherever long-lived connections cannot be supported.

*Can shared storage simply expire old state?*
It needs garbage collection logic, and the timing is a trade-off. Cleaning up aggressively can cut storage costs but limits how long users have to respond. Cleaning up less aggressively accommodates slow users and costs more to store. In horizontally scaled deployments, the store additionally requires distributed locking or consensus protocols.

*Did the MCP SDKs handle the storage integration?*
They did not at the time of the proposal. The tool implementation needed special behavior to work with the store, and the SDKs had no hooks for it, so writing in-line code via the SDKs was very hard.

*Does the proposal drop tools that need stored state?*
No. It optimizes for ephemeral tools, which accumulate no server-side state, and still supports persistent tools, which do accumulate state and generally require a persistent storage layer anyway. Persistent tools follow a slightly different workflow that leverages Tasks, and the data structures are the same for both.